**Q: I'm new to MCP Apps. Once my HTML is showing in the conversation, how does it find out what the tool was called with and what it returned?**

Two handlers on `App`, the JavaScript browser client in `@modelcontextprotocol/ext-apps` 1.x, deliver that. `app.ontoolinput` receives the tool call's `arguments`. `app.ontoolresult` receives the result that the host pushes, including `structuredContent` (the object meant for the UI) and `content` (the text for hosts that don't render UI). The MCP Apps quickstart draws from `structuredContent` and falls back to `content?.[0]?.text` when it is absent. Set both handlers before `app.connect()`. This shortened version updates only the summary line:

```js
const $ = (id) => document.getElementById(id);
let lastArgs = { sides: 6, count: 1 };
const show = ({ structuredContent: sc, content }) => {
  $("summary").textContent = sc ? sc.count + "d" + sc.sides + " → total " + sc.total : (content?.[0]?.text ?? "?");
};
app.ontoolinput = ({ arguments: args }) => { if (args) lastArgs = { ...lastArgs, ...args }; };
app.ontoolresult = show;
await app.connect();
```